The "MCP + skills" story is something Anthropic's "The Complete Guide to Building Skills for Claude" advises authors to highlight when positioning a skill. The guide's example pitch reads: "Our MCP server gives Claude access to your Linear projects. Our skills teach Claude your team's sprint planning workflow. Together, they enable AI-powered project management."